Rolling back Claude Code's self-hosted Agent Proxy (public beta), or running self-hosted runners that register directly, requires a path to the Anthropic API that doesn't pass through the proxy. Have a fast method ready for restoring that path in the runner egress rule. It carries a cost, because sessions on those runners gain the same direct route for as long as it stays open. When all the runners it covers register through the proxy and pass the token check, shut it again. This path is called direct API access.